**Q: How do I see what Claude was doing in PowerPoint right before it froze?**

Ask the user for the transcript. In Claude for M365, they select More options in the Claude pane, then Download Transcript. The downloaded file contains the chat and shows what Claude was doing when the problem started.

Have the user send the file through your usual support channel along with the time of the freeze, and ask whether PowerPoint closed or just stopped responding. The time matters because you will use it to line up the transcript with other records, such as Reliability Monitor and Event Viewer on Windows.